Kwame, an account manager at a print shop, has a Slack direct message with a coworker and a client from another company, connected through Slack Connect. He mentions Claude to summarize the order changes and gets nothing. He asks his administrator to flip whichever switch is blocking it.

No such switch exists. Claude Tag doesn't answer in a group DM (a Slack direct message among several people) that includes someone from another company through Slack Connect, and no setting changes that.

Organizations on Slack Enterprise Grid have a second case to know about. Claude Tag also doesn't answer in a group DM when the people in it share no workspace. A silent Claude in a multi-person chat is therefore a reason to check who is in the conversation: an outside company's participant, or on Enterprise Grid, participants with no workspace in common.